A small studio building an interactive fiction game wants quicker replies from the Claude API. The developer has postponed the work on the assumption that an access request must always be approved first.

The feature is fast mode, used by sending `speed: "fast"`, and a request isn't always needed. Some Claude models come with a default fast mode rate limit, and for those models an organization on a qualifying usage tier doesn't have to ask for fast mode access. The models and tiers that qualify are listed under Rate limits for fast mode, and the organization's own limits appear on the Rate limits page in the Claude Console.

If the game runs on Claude Opus 5, the studio should know that fast mode is in research preview for that model. Fast mode isn't available on Claude Platform on AWS.